**Integration Considerations in the S&P Global Corp Dev Tear Sheet**

The S&P Global plugin in Anthropic's anthropics/financial-services repository contains a tear-sheet skill, which produces short company profiles as Word documents. Its Corporate Development (Corp Dev) template profiles a potential acquisition target for an internal team. The eighth section of that template, Integration Considerations, is required and may not be cut. The template calls it the "analytical capstone" of the tear sheet.

This part of the profile draws its content from everything above it. It consists of 3-4 substantive bullets, and it must be clearly labeled as analytical observations, so that a reader does not take them for facts from the data source. The bullets cover four themes. Key risks include customer concentration, key-person dependency and technology debt indicators. Integration complexity depends on geography (a multi-country target is harder), employee count and the number of products. Synergy signals are shared customers, complementary products and overlapping technology vendors. Open questions are what a corp dev team would need to diligence before making a bid.

The template is strictest about the last theme. Open questions must be concrete, actionable diligence items. Its good examples are the regulatory approval timeline and jurisdictions, change-of-control provisions in key contracts, key-person retention risk (especially founders/CTOs), customer contract transferability, IP ownership structure and outstanding litigation. Its bad examples are "How defensible is X?" and "What is the long-term market opportunity?" The template rejects these open-ended strategic questions because they are analyst questions, not diligence items.